# Troubleshooting: a project tag request returns `404`

**Applies to:** the Admin API endpoints for project tags (beta, for eligible Claude Enterprise organizations). Project tags are labels such as `cost_code` = `CC-4410` on claude.ai projects, used to group usage and cost.

**Symptom:** A request to read or set one project's tags fails with a `404` error. With the Python SDK, the failing call might be this one:

```python
client = anthropic.Anthropic()

project_tags = client.beta.organization.apps.projects.tags.retrieve(
    "claude_proj_01KGp4eZNug9ri4kE35RSppq"
)
```

**Known kinds of project that produce this error:**

1. The project is protected with trusted devices.
2. The project has been deleted.
3. The project belongs to a different organization.
4. claude.ai created the project itself, to support one of its own features.

**How to read the result:** The status code alone does not prove that the project is gone. A project protected with trusted devices still exists, yet a tag request for it gets the same `404` as a request for a deleted one. The four cases above are also not a complete inventory. Other projects can return `404` too, so ruling out all four does not mean that the error is impossible.

**What does not explain it:** Archived status is not the cause, because an archived project's tags are readable and settable like those of any other project.

**Also check the ID:** A classic project's ID starts with `claude_proj_` and differs from the ID shown in its claude.ai URL. Take it from a CSV export in claude.ai, the Analytics API, or the Compliance API.